Required, optional or refused: one header on Claude Platform gets all three treatments. Claude API calls made with an organization-scoped Developer API key must include it every time. Calls made with a key limited to a single workspace can skip it, though any value they do send has to match that workspace. The Admin API refuses it, so it stays off those requests. The header is `anthropic-workspace-id`, which names the workspace for a request.